No credential has to appear in local code that calls the Claude API through an SDK. Create the client with no arguments (the Java SDK does this with `fromEnv()`), and it finds the access token stored by an earlier `ant auth login`. Later `ant` CLI commands find that token too. The sign-in is passed over if `ANTHROPIC_API_KEY` is set or if your code hands the SDK a credential itself.